**Q: We use server-managed settings for Claude Code. Is setting `disableDesktopLocalSessions` on the server side enough?**

No. If you deliver server-managed settings, set `disableDesktopLocalSessions` there and also on each computer. This managed key turns off on-device Code sessions in the Claude desktop app (v1.37937.0 or later). Use the JSON Boolean `true`, as in this `managed-settings.json`:

```json
{
  "disableDesktopLocalSessions": true
}
```

When the two places disagree, `false` in one doesn't guarantee that local sessions stay available, because `true` in the other place can turn them off. Organizations that don't deliver server-managed settings have a simpler case: the desktop app reads the key from one managed source by default.